## Decision guide: should a gateway expose the cloud provider's format to Claude Code?

This choice applies when the upstream behind your LLM gateway is Amazon Bedrock or Google Cloud's Agent Platform (formerly Vertex AI).

**The benefit.** Exposing the provider's own format instead of the Anthropic Messages format spares the gateway from bridging between what Claude Code sends and what the provider accepts.

**The client setup.** Each developer sets one pair of variables that points at the gateway:

```bash
# Amazon Bedrock format
export CLAUDE_CODE_USE_BEDROCK=1
export ANTHROPIC_BEDROCK_BASE_URL=https://gateway.example.com

# or Agent Platform format
export CLAUDE_CODE_USE_VERTEX=1
export ANTHROPIC_VERTEX_BASE_URL=https://gateway.example.com
```

From then on Claude Code uses that provider's model IDs, request fields and defaults. Weigh these three consequences before choosing:

| Question | Behavior in the Bedrock or Agent Platform format |
| :- | :- |
| Which model IDs arrive by default? | The provider's form, such as `us.anthropic.claude-opus-4-8` on Amazon Bedrock. The Anthropic Messages format would send an Anthropic ID such as `claude-opus-4-8`. |
| What is sent for a model ID Claude Code doesn't recognize, such as a gateway alias? | Thinking with a fixed budget in place of adaptive reasoning, with no effort or context management fields. Mid-conversation system messages are still sent. |
| Which model runs background tasks, such as session titles? | The default Sonnet model, or the main model once one is selected. `ANTHROPIC_DEFAULT_HAIKU_MODEL` overrides this by pinning a model. |

A gateway that routes on model ID should match the provider's form. A gateway that hands out aliases should expect requests for them to arrive without adaptive reasoning, effort or context management.